**Less copying between windows**

At a small software firm, a developer pastes functions from her editor into a chat window and pastes the fixes back. Down the hall, the finance manager does the same with spreadsheet ranges and email drafts.

The same Claude is available closer to their work. For the developer, the fit is Claude Code, which is Claude in the terminal and editor, meant for engineers and developers. She can work with Claude in the places where she already writes code.

For the finance manager, Claude runs inside the apps he already uses. It is available in Excel for his spreadsheets and Outlook for his email, as well as in Word, PowerPoint and Chrome. Claude is also on mobile, for when either of them is away from a desk.